# Briefing: keeping subjects and answers apart in CAISey

Anthropic's Claude for Financial Advisors plugin lets Claude ask CAISey, the assistant of CAIS, about clients' alternative investments and about funds, using the `ask_caisey` tool. Several rules in its file `providers/cais/ask-caisey.md` draw boundaries so that material from one place is not applied to another. They work at three levels.

**Between threads.** A thread has one subject. If Claude has been asking about one household and next needs to ask about another, that question opens a new thread. So does a question about a fund with no client named, such as one about the fund's redemption terms.

**Within a thread.** The household established at the start stays fixed. A later answer that names a household must name the same one. Where it names another, Claude is told to return the status `IDENTITY MISMATCH` and to ask nothing more.

**Between answers.** Citations belong to the answer they arrived with. A bracketed number in an answer's text, `[1]` for example, refers to the entry in that answer's `citations` list that has the same `citation_number`. The entry identifies three things:

- `file_name`, the document cited;
- `page_numbers`, the pages within it;
- `citation_id`, the citation's identifier.

When a value comes from the follow-up answer, its citation is looked up in the follow-up's list, and a value from the opening answer is looked up in the opening answer's list. The file forbids borrowing an entry from another answer and records why: a single `citation_id` has pointed at two different pages in two answers.